**The deprecated `id` field of `DeletedRBACGroup`**

`id` is a deprecated field of the `DeletedRBACGroup` object, the response of the Claude API's Delete RBAC Group endpoint (Claude Enterprise organizations only). It holds the ID of the RBAC Group. Code should read `rbac_group_id` instead. Switching changes nothing in the data, because `id` always has the same value as `rbac_group_id`.